Block-level cache control in Messages API requests stayed usable for fine-grained optimization when a simpler caching option appeared next to it on February 19, 2026. A developer could combine the two approaches. At launch the new option was available on Microsoft Foundry and the Claude API, and it was enabled with one `cache_control` field in the request body. Its name is automatic caching.